Structure, layout, imagery and copy are the four parts of building a presentation that Gamma takes on for its users. What the person does is describe a topic or connect their source material. This division of work is the basis for the claim in Gamma's Claude Marketplace listing that the platform dramatically reduces presentation prep.